Kenji, an IT support lead at a university, keeps an inventory of every add-on that staff use with Claude. For each entry he records the exact actions it exposes. A registrar's office has asked for a database add-on, and he needs the full list.

The add-on is Blaze SQL, a plugin in the Claude marketplace that lets Claude query a database or warehouse. Its listing shows twelve tools, which can be grouped by name:

- Schemas and tables: `list_schemas`, `list_tables`, `describe_tables`
- SQL and its results: `execute_sql`, `graph_sql_result`
- Dashboards: `list_dashboards`, `read_dashboard`, `search_dashboards`
- Saved queries: `list_saved_queries`, `read_saved_query`, `search_saved_queries`
- Schema context: `suggest_schema_context_update`

Dashboards and saved queries each have a list, a read and a search tool. Kenji enters all twelve names under Blaze SQL in his inventory.